**Q: If I share an AI app I built as an artifact in Claude, my friends will each need to get an API key, right?**

No, they won't. According to Anthropic's July 25, 2025 announcement of Claude-powered artifacts, which are apps built in the Claude app that interact with Claude through an API, each person who uses such an app authenticates with their existing Claude account. Anthropic states that no one needs to manage API keys, and that covers you as the creator as well as the people you share with. Your friends use the Claude account they already have, and their API usage counts against their own subscriptions.